# Review checklist for a C++/CLI wrapper's string inputs and teardown

The Zoom plugin, a partner-built plugin in the GitHub repository anthropics/knowledge-work-plugins, contains the UI Integration Guide for Zoom Video SDK Windows. Among its numbered C++/CLI patterns for .NET integration, Pattern 3 handles native-to-managed callbacks with `gcroot<T^>`, Pattern 4 combines a destructor and finalizer for IDisposable, Pattern 5 converts strings, and Pattern 6 converts arrays and buffers. The questions below compare a wrapper with the samples for Patterns 4 and 5, where `ManagedWrapper` is the managed class, `m_pNative` its native SDK object and `m_pHandler` its native event handler.

**Are outgoing strings marshaled?** With `<msclr\marshal_cppstd.h>` included, a managed `String^` becomes a `std::wstring` through `msclr::interop::marshal_as<std::wstring>(name)`, or a `std::string`, the form that the guide labels UTF-8. Native code receives `.c_str()`.

```cpp
void SetNameUtf8(String^ name) {
    std::string nativeName = msclr::interop::marshal_as<std::string>(name);
    m_pNative->setNameUtf8(nativeName.c_str());
}
```

**Does the destructor consult a flag?** `~ManagedWrapper()` does its work only when `m_disposed` is false, and it sets the flag to true afterward.

**Does it delegate to the finalizer?** The destructor calls `this->!ManagedWrapper()` and ends with `GC::SuppressFinalize(this)`, since the finalizer is no longer needed once its logic has run.

**Is teardown the reverse of creation?** In `!ManagedWrapper()`, `m_pHandler` is deleted before `m_pNative`, and `m_pNative->shutdown()` comes before `delete m_pNative`.

**Is every pointer guarded?** Each deletion sits inside a null check and is followed by an assignment of `nullptr`.

```cpp
if (m_pNative) {
    m_pNative->shutdown();
    delete m_pNative;
    m_pNative = nullptr;
}
```